**Ranking advisors by how few executors accept them**

Sorting the valid advisors of the Claude API's beta advisor tool by the number of executors (top-level request models) that accept them puts two version 4.6 models at the bottom. Last place goes to an advisor that only Claude Haiku 4.5 and Claude Sonnet 4.6 will take, which is `claude-sonnet-4-6`. One step above is an advisor taken by those same two executors plus Claude Opus 4.6, and refused even by Claude Haiku 5.5 and Claude Sonnet 5. That one is `claude-opus-4-6`.